**Pairing transcript: building an attachments panel for Managed Agents sessions in Java**

Two developers are adding a panel that shows and edits what is attached to an open Claude Managed Agents session (beta), using the Anthropic Java SDK.

**Ines:** The panel needs attach, show and remove. How many APIs is that?

**Tomas:** One. The things attached to a session are called resources, and `client.beta().sessions().resources()` has `add`, `list` and `delete`. Import `ResourceAddParams` and `ResourceDeleteParams` from `com.anthropic.models.beta.sessions.resources`.

**Ines:** For attach, I already hold `file` from an upload.

**Tomas:** Build the file resource from its ID, wrap it, and pass the session ID alongside.

```java
var resource = client.beta().sessions().resources().add(session.id(), ResourceAddParams.builder()
    .betaManagedAgentsFileResourceParams(BetaManagedAgentsFileResourceParams.builder()
        .fileId(file.id())
        .build())
    .build());
```

**Ines:** It printed an ID starting with `sesrsc_`, like `"sesrsc_01ABC..."`. For the rows, can I treat every entry as a file?

**Tomas:** No, a GitHub repository can be attached too. The entries are a discriminated union, meaning that each one is one of several variants. Test the variant, narrow it, and then read `id()` and `_type()`.

```java
for (var entry : client.beta().sessions().resources().list(session.id()).data()) {
    if (entry.isFile()) {
        var f = entry.asFile();
        System.out.println(f.id() + " " + f._type());
    } else if (entry.isGitHubRepository()) {
        var repo = entry.asGitHubRepository();
        System.out.println(repo.id() + " " + repo._type());
    }
}
```

**Ines:** And remove starts with `session.id()`, as attach does?

**Tomas:** The order flips. The resource's own `sesrsc_` ID leads, and the session ID moves into the params.

```java
client.beta().sessions().resources().delete(resource.id(), ResourceDeleteParams.builder()
    .sessionId(session.id())
    .build());
```